Threshold-based compaction, the Messages API feature that summarizes a long conversation, defaults to a trigger of 150,000 tokens and accepts values down to 50,000, as tested on Claude Haiku 5.5. During Anthropic's October 21, 2026 measurements, it fired on the first request whose whole prompt had reached the trigger. That count covered the system prompt, the tokens read from the prompt cache, and the tokens written to it, so cached content counted toward the trigger.